Unattended scheduled runs and the live setup conversation reach Sentry through separate authorizations in the Sentry triage quickstart for Claude Managed Agents, which is why a user sees a second browser window. Claude is instructed by the quickstart's CLAUDE.md to explain this before that window appears, to keep Sentry tokens out of `.env`, shell variables and the agent prompt, and to leave Claude Code's credential storage uninspected and uncopied. The conversation relies on Claude Code's Sentry plugin credential, while scheduled runs rely on the grant stored in the vault by `oauth_setup.py`.